**Q: So I remember we talked about Q4 planning in some Zoom call in early March, but I have no idea which one. How would Claude find it and pull up what's attached to it?**

The Zoom plugin's `zoom-mcp` skill lays out three steps using Zoom's MCP (Model Context Protocol) tools. First, call `search_meetings` with a query in `q` and a date range in `from` and `to`. Next, choose one of the meetings that comes back. Finally, call `get_meeting_assets` with `meetingId` set to that meeting's ID or UUID.

```text
search_meetings
  q: "Q4 planning discussion"
  from: "2026-03-01"
  to: "2026-03-06"
→ choose a returned meeting
→ get_meeting_assets  meetingId: "MEETING_ID_OR_UUID"
```

The search needs the scope `meeting:read:search`, and the asset call needs `meeting:read:assets`.